**If my agent makes four API requests to finish one tool loop, is that four assistant turns?**

No, it is one. In the Claude API, a tool loop with thinking counts as a single assistant turn, however many requests it takes. A user message that carries tool results continues the turn in progress, and the turn ends only when Claude gives its full response.

```text
User:      What's the weather in Paris?
Assistant: [thinking] [tool_use: get_weather]
User:      [tool_result: 20°C, sunny]
Assistant: [thinking] [text: It's 20°C and sunny in Paris.]
```

That exchange takes two requests, yet both assistant messages belong to the same turn. The `tool_result` message has the user role, but it doesn't start a new turn.